Three tickets land on an internal tools developer at a construction firm. Site leads want Claude to behave differently in each building project's Slack channel. The IT manager wants a report of what is configured where. The estimating team wants Claude to reach its GitHub repositories from their channel.

All three map to the Claude Tag API, a beta for Claude Enterprise organizations. Claude Tag is Claude working as a teammate in Slack, and its API has three main jobs:

- **Change settings:** adjust how Claude behaves in a channel or workspace.
- **Audit settings:** see which settings apply and where each comes from.
- **Give access to tools:** attach a Claude Tag Bundle, a named set of access to the organization's tools, to a channel or workspace.

Auditing needs an Enterprise Admin API key with `read:claude_tag`, and making changes also needs `write:claude_tag`. Connecting a Slack workspace stays in claude.ai.